A key scoped to a workspace is rejected with 401 by the IP allowlist endpoints of the Claude Admin API (beta), as is an absent or invalid credential, or one made for a parent organization and not in one of its organizations. Too little access, meaning an Enterprise Admin API key without the scope or a linked role that can't manage the allowlist, yields a plain 403. An organization of an unserved type, such as one no longer on Claude Enterprise, sees 400 `organization_type_not_supported`. When reads are allowed but replacement isn't because Anthropic sets the list, the code is 403 `ip_allowlist_changes_disabled`.